**How do I define "first run" per organization, and what if the endpoint call fails that day?**

In the Compliance API's Security posture daily check, which compares stored attestation activities with current results, keep a list of the organizations that return a 200. The `evaluated_at` of an organization's first 200 marks your first run for it.

An organization that the Security posture endpoint does not serve returns a 404 on every run. Record that as not read on this run. Pace your calls and handle 429 Too Many Requests responses with retries; if an organization's calls still fail after those retries, it is also not read on this run. A failed call is not a change, so don't record one from it.